**Does the Python Agent SDK ship an S3 or Redis session backend I can just import?**

Not as an importable module. The Claude Agent SDK for Python (`claude-agent-sdk`) defines a `SessionStore` protocol for mirroring session transcripts to a backend, and its repository contains reference adapters for S3, Redis and Postgres under `examples/session_stores/`. They are reference implementations written to validate the interface. They aren't packaged, and they aren't maintained as production code.

To use one, copy the adapter file into your own project, install the backend's client library yourself (`boto3` for S3, for example), and check your copy with `run_session_store_conformance` from `claude_agent_sdk.testing`. Your code then imports the adapter from your project rather than from the SDK.